A sales director complains that the proposal-writing plugin promised to her team is nowhere to be found. An engineer adds that a different plugin still acts like last week's build in Claude Code. Both reports land with the owner of their Claude Enterprise plan.

For the missing plugin, the owner checks its installation preference in the marketplace settings, because members don't see anything set to "Not available." She also confirms that Cowork and Skills are both enabled for the organization, which plugin marketplaces require.

The stale plugin may only be a matter of timing. Changes to an organization plugin reach each member on their next session or plugin refresh, and Claude Code picks them up the next time the user starts it. If a restart doesn't help, she checks the plugin version in the marketplace to confirm that the upload succeeded.